Some coding work calls for more than line suggestions or a conversation about code. Tracking down a bug, refactoring a module, writing tests or preparing a pull request means reading the real repository, changing files and executing commands from start to finish. An agent does that, which sets it apart from autocomplete tools and chat windows. Anthropic's agent for this purpose is Claude Code, and it requests the user's permission ahead of any risky action.